**Q: Okay, so I've published my site through the WeInc connector in Claude. Is the chat still useful to me now, or is its job done?**

The chat stays useful after publishing. Ask Claude "any new enquiries?" and you can read what visitors sent through your site's contact form. Ask "is my site on Google?" and you will see whether search engines can read the site. The WeInc connector can also give you a printable QR code that opens your site. All three are available by asking in the Claude conversation.